**Added a user to a group, but the response has no `group_id`**

*I'm new to role-based access control (RBAC) in Claude Enterprise. I call the add-member endpoint and want to confirm which group the person landed in. An old snippet reads `group_id`, and another reads `roles` on the group itself. Neither exists for me.*

Those snippets predate API version `2026-10-21`, which newer SDK and `ant` CLI releases send by default. Use these names:

| Response | Old | New |
| --- | --- | --- |
| RBAC group members: list, add, remove | `group_id` | `rbac_group_id` |
| RBAC groups: create, list, retrieve, update | `roles` | `role_ids` |

The old fields are simply missing on this version, with no error. Claude Enterprise organizations call these endpoints with a scoped key that the primary owner creates in claude.ai, not an `sk-ant-admin` key.